**Q: As I understand it, Anthropic's Code Modernization Playbook sees API gateways as the replacement for direct system-to-system links and file drops. Is that right?**

Yes. According to the playbook, modern integration architectures consolidate legacy point-to-point integrations and file-transfer integrations into managed API gateways. It credits those gateways with providing three things centrally: security, monitoring and version management. The playbook presents this consolidation as the answer to the maintenance burden of older patterns, in which point-to-point connections grow into complex webs of dependencies and file transfer protocols struggle with real-time requirements. The claim appears in the playbook's integration modernization use case, one of four it says teams can apply with agentic coding tools like Claude Code.